`max_turns` and `timeout_seconds` are case settings in Claude Code's `claude plugin eval` that limit how long a run can go. The defaults are 10 turns and 300 seconds. When runs hit the turn cap or time out on a task that needs more room, raise the values in the case, for example:

```yaml
max_turns: 20
timeout_seconds: 600
```

To cap spending, use `--max-cost-usd` rather than tight values for these two settings.